**Result text limit for app tools**

Result text from an app tool, a tool registered in an MCP App's view for Claude to call, is capped at 100,000 characters. A longer result is cut: Claude gets the first 100,000 characters of text, plus a line saying that the rest was removed. `structuredContent` is handled differently, because Claude can receive none of it when it is longer than the limit.